**Displaying one chosen participant in Zoom Custom UI**

Putting a particular participant's video in a render slot takes a required binding step in the Zoom Meeting SDK for Windows: the slot is tied to the user through `Subscribe(userId)`. The partner-built Zoom plugin in the anthropics/knowledge-work-plugins repository shows the calls made after a `dynamic_cast` of the new element to `INormalVideoRenderElement*`, with 360p as the sample resolution:

```cpp
pNormal->Subscribe(userId);
pNormal->SetResolution(VideoRenderResolution_360p);
pNormal->SetPos(rect);
pNormal->Show();
```

The element that works this way is the normal element, requested from `CreateVideoElement` as `VideoRenderElement_NORMAL`.